# Why Flat Lists of MCP Primitives Became a Working Group Topic

In the Model Context Protocol (MCP), the primitives are Tools, Resources, Prompts and Tasks, and the protocol maintains them as flat lists. Such lists can grow long and cumbersome. The MCP Progressive Disclosure Working Group explores how primitives might be organized beyond these flat lists, and how that organization might help both MCP servers and MCP clients.

Three costs of long lists define the problem that the group works on. The first is context overload: a primitive list loaded into the context of a large language model (LLM) can overwhelm the model, which leads to confusion and poor selection. The second is inefficient operation, because a long list in the context uses up many tokens and so raises processing cost and response latency. The third is poor developer experience, since primitives are harder to manage and maintain when there are no tools for organizing them.

Many possible mechanisms for organization are emerging, and it may be too early to select one of them as canonical. Different servers already implement similar features, but without standardization clients are limited in how effectively they can use those features. The group therefore supports reference extensions for varied strategies, with grouping, tool-search and code-mode as examples.

The working method follows from that position. The group documents the diverse requirements of clients, servers and gateways, supports the reference extensions, and passes its recommendations into the SEP process, which is the route that recommendations about the protocol take. It does this instead of settling on a single canonical pattern early.